**Q: We rename IAM users now and then. My understanding is that for `created_by.iam_user_actor` on a Terraform-managed Bedrock agent, the ID survives a rename while the ARN doesn't. Is that correct?**

Yes. Renaming an IAM user changes its ARN and leaves its ID as it was. In the Anthropic Terraform provider, the `anthropic_beta_bedrock_agent` resource (a Managed Agents agent on Amazon Bedrock) exposes both values under `created_by.iam_user_actor` as read-only strings. The `arn` field is the IAM user's ARN at the time of the request, so it can differ from the ARN that the user has after a rename. The `iam_user_id` field is the IAM user's unique ID. To match the entry to a user who has since been renamed, compare `iam_user_id`.